A genealogy app's research agent begins each conversation on one family line. Ten minutes in, the user asks about a spouse's ancestors, and the developer wants to swap in the long-term notes for that second family while the conversation continues.

Claude Managed Agents keeps such notes in memory stores, a beta feature. A memory store is a collection of text documents that survives after a session ends. The swap won't work, because a running session can neither gain nor lose a memory store. File resources don't share this restriction. Stores are named once, in the `resources` array of the request that creates the session; C# and Go spell the field `Resources`.

The developer should therefore work out beforehand which family stores a conversation may need and list them all at creation. One session accepts at most 8 stores.